**`getSubagentMessages()` and messages a subagent read**

`getSubagentMessages()` returns a subagent's messages in the Claude Agent SDK for TypeScript. Version 0.3.285 widened its output so that it also includes the messages the subagent read while it ran, for example a message sent to it. The function's `offset` and `limit` count these added rows, so they take up positions when results are paged.